**`--strict-mcp-config`**

`--strict-mcp-config` is a Claude Code startup flag that narrows which Model Context Protocol (MCP) servers a session loads. With it, Claude Code loads the servers you pass through `--mcp-config` and skips those configured in places such as the project's `.mcp.json`. One behavior depends on version: skipping the approval prompt for the project-scoped servers that aren't being loaded requires Claude Code v2.1.246 or later.